A platform engineer for a recipe app is connecting Claude to an MCP server in her Kubernetes cluster. Her draft runbook has a person copying a token from a web page and generating certificates on a laptop, and she would like to delete those steps.

For the Helm chart that installs MCP tunnels on Claude Platform (research preview), programmatic access is the recommended way to authenticate to the Tunnels API, since nobody handles secrets by hand. The chart's setup component exchanges the cluster's projected ServiceAccount token through a Workload Identity Federation rule. It then fetches the tunnel token, generates a certificate authority (CA) and a server certificate, registers the CA with Anthropic, and stores everything in a Kubernetes Secret. Her part is to register the cluster's OIDC issuer and create a federation rule scoped to `workspace:manage_tunnels`.